Picking a Claude model that is hosted only on Anthropic narrows the deployment type in Microsoft Foundry to a single possibility. Hosted on Anthropic, the option in which the service runs on Anthropic infrastructure, supports nothing other than Global Standard. Hosted on Azure is wider: it supports Global Standard as well, and it is the only hosting option for Claude in Microsoft Foundry that offers the second deployment type, US Data Zone Standard.